Ninety-two percent of the feedback that a board actually raised had been anticipated by Claude, by the account of the executive who compared notes after the meeting. The test dated from August 2023: two leaders gave their board materials to several AI platforms, each told to play a board member and offer likely questions and feedback. Anthropic's case study reports the 92% figure without giving a model version. The leaders were COO Taylor Malmsheimer, who cited the number, and CEO Greg Shove of Section.